**Question:** Streaming with the Anthropic C# SDK: the tool call's start event shows an empty input. Where are the arguments?

**Answer:** They come afterwards, in pieces. According to the SDK's contributor guide, CLAUDE.md in anthropics/anthropic-sdk-csharp, streamed `tool_use`, `server_tool_use` and `mcp_tool_use` blocks start with `input: {}`. The real JSON then streams as `input_json_delta` fragments, and your code needs to fold those fragments back into the block.

The guide adds a warning for anyone doing that folding: the fragments may be truncated when the stream stops early, so the assembled JSON is not always complete.